Nadia runs a small e-learning startup, and her one-line workaround works only on some days. Her repository's `CLAUDE.md` says:

```markdown
Please read AGENTS.md before you start.
```

In Claude Code that sentence doesn't load anything. Claude sees `AGENTS.md` only if it decides to open the file. The `CLAUDE.md` also blocks the automatic route, because by default Claude reads `AGENTS.md` only when no `CLAUDE.md` is in the working directory or above it.

Nadia has two dependable fixes. She can delete the `CLAUDE.md`, so that Claude Code v2.1.277 or later reads `AGENTS.md` directly, provided no `.claude/CLAUDE.md`, `CLAUDE.local.md`, or parent `CLAUDE.md` remains. Or she can replace the sentence with an import, which includes the file's content along with `CLAUDE.md`:

```markdown
@AGENTS.md
```